For the summary slide, the developer of a board game rules assistant picks the biggest number available: the jump on the questions she studied while rewriting the prompt. The assistant runs on the Claude API, and she improved it with `/claude-api hillclimb`, a loop that runs an eval, reads failures, makes a change and reruns.

That number belongs further down. The questions read during iteration form the train split, and gains there are supporting detail. The report's claim concerns the test split, the cases held out and left unopened. Its headline gives the test score at baseline, the test score at the winning round, a confidence interval on each, and the delta between them. If the intervals overlap, or a paired test over cases isn't significant, the headline says the delta is within noise and recommends not merging.